**Q: Writing an internal design doc for a Claude feature, and I want to link a reference for the terminology so nontechnical reviewers can follow along. What should I link to?**

Link to the Claude Platform Glossary at https://platform.claude.com/docs/en/about-claude/glossary. It collects key terms and concepts, and its scope has two parts: working with Claude, and working with language models. That suits a design document whose vocabulary mixes the two.

The Glossary is one of five learning resources in the Claude Platform documentation, and it is the one devoted to terms and concepts. Should a reviewer later want lessons instead of terminology, send them to the step-by-step courses at https://academy.claude.com/courses.